Anthropic's Code Modernization Playbook describes enterprise-grade security for agentic coding tools under the heading "Secure by design." In its account, code and queries go directly to AI models via encrypted APIs without passing through intermediary servers. The tools also demonstrate their work transparently: they show planned changes and request approval before modifying code.